The `list_amount` field gives a row's cost at list prices, alongside `amount`, which is the cost after discounts and before any credits. Both appear in Usage and Cost Analytics API cost rows, including the beta report by claude.ai project and project tag for Claude Enterprise organizations. One exclusion applies to the pair: on a seat-based Enterprise plan, neither `list_amount` nor `amount` includes usage that seats cover.